**Why a new Claude Tag allow entry misses `PUT` while a block entry catches it**

Two domain entries added to Claude Tag Bundles with nothing but a host can treat a `PUT` request differently. The block entry matches it, since its default covers every method. The allow entry doesn't, since its default is only `GET`, `HEAD` and `OPTIONS`. The field behind this is `methods` in `match`. List any of `GET`, `HEAD`, `POST`, `PUT`, `PATCH`, `DELETE` and `OPTIONS` there, or send `null` for all methods. This applies to the Claude Tag API, a beta available only to Claude Enterprise organizations.

```json
{"match": {"hosts": ["api.example.com"], "methods": ["GET", "PUT"]}, "action": {"type": "allow"}}
```